**How does my Kotlin MCP client tell whether Claude gave an answer or wants a tool run?**

Inspect each block in `response.content()`. The Kotlin MCP client tutorial (protocol version 2025-11-25, model `claude-haiku-5-5`) does this in `processQuery`, its function for handling a user's query:

```kotlin
val toolUses = mutableListOf<ToolUseBlock>()
response.content().forEach { block ->
    when {
        block.isText() -> finalText.add(block.text().get().text())
        block.isToolUse() -> toolUses.add(block.toolUse().get())
    }
}

if (toolUses.isEmpty()) return finalText.joinToString("\n")
```

Text blocks have their text added to `finalText`, a mutable list of strings holding the output. Tool-use blocks, which are Claude's requests to call a tool, are gathered as `ToolUseBlock` objects. When a response contains none of them, the function is done and returns the accumulated text joined with newlines.